**Worked example: a Wix store that is considering a coupon**

Suppose the owner of a Wix Stores shop sees weak sales and is thinking about a percentage coupon. Three skills in the Claude marketplace plugin WiX Stores Sales & CRO - Automations.app match the questions involved. The order below is one way to use them, and the capabilities are those the plugin's listing describes.

*First question: where are sales being lost?* The owner gives the store URL and aggregate funnel data, meaning totals for each step toward an order, to `wix-stores-conversion-funnel-diagnostics`. That skill diagnoses why the store is not converting. It identifies the step losing sales, tells tracking issues apart, and recommends a measured fix.

*Second question: would the coupon pay for itself?* Here the owner turns to `wix-stores-discount-profit-calculator`, which calculates break-even conversion and contribution profit for Wix Stores offers. Break-even conversion is the conversion level at which an offer covers what it gives away, and contribution profit is what orders leave after their variable costs. The skill handles percentage coupons, free shipping thresholds, bundles and the option of no offer, so the coupon can be set beside those alternatives. It compares expected orders and checks discount stacking, the case where several discounts apply together.

*Third question: how can the choice be tested?* An offer is one of the four things that `wix-stores-cro-experiments` can build a measurable conversion experiment around, the others being an observed product page, gallery or signup. CRO here means conversion rate optimization. The skill is used for Wix Stores change plans, analytics guardrails and mobile merchandising.